An engineer at a logistics firm wrote a script that sends Claude the same warehouse manual twice in a row, with a different question each time. She expected the second call to benefit from the first, since Claude had handled the manual seconds earlier.

Without prompt caching enabled, nothing carries over. Claude breaks the input into tokens (smaller units of text), creates an embedding (a mathematical representation) for each one, and adds context from the surrounding text. Once the response is sent, it discards all of that work, and the next request starts from scratch.

Prompt caching changes this by saving the work in a cache instead of discarding it. Her first call would write to the cache and her second would read from it, provided the manual's text is exactly the same and the cache is still alive. The Claude Academy Vertex AI course puts that lifespan at 5 minutes.